Mechanics at a motorcycle shop ask a tablet assistant about torque values, and every question travels with a 100K-token service manual. The developer starts caching the manual on Claude Haiku 4.5 and is surprised that the first request costs more than before.

Prompt caching has separate prices for writing content into the cache and for reading it back. On Claude Haiku 4.5, whose base input price is $1 per million tokens (MTok), the rates are:

- 5-minute cache write: $1.25 / MTok
- 1-hour cache write: $2 / MTok
- Cache read: $0.10 / MTok

For the manual, plain input costs $0.10, a 5-minute write $0.125, a 1-hour write $0.20, and each read $0.01. The savings come from reads. These rates belong to Claude Haiku 4.5; the price of a cache read differs by model.